A news publisher serves static files from a separate content host. Its developer wants the public keys that go with agent tokens to live there, while the token issuer keeps its own address. On a self-hosted Claude Managed Agents server, `agent_identity.jwks_uri` (`CMA_AGENT_IDENTITY__JWKS_URI`) handles this case.

The setting is the URL that the issuer's discovery document gives for the key set. Its default is `<issuer>/.well-known/jwks.json`, where `<issuer>` is the `agent_identity.issuer` URL. Set it only when the key set is hosted somewhere other than under that URL.

```yaml
agent_identity:
  issuer: https://agents.example.com
  jwks_uri: https://static.example.com/agent-keys/jwks.json
```

Give the same value to `export-issuer` too. Each time the keys change, update the key set at every URL that serves your keys, including the content host and any copy still served under the issuer URL.